Claude Duet, Anthropic's agent that drafts and sends messages for a user, has automated checks that can block a message containing sensitive information. When that happens, it can decide to rewrite the message without the sensitive information and share the new version with the user for approval. Anthropic acknowledges that these safeguards will occasionally miss something or flag a harmless message, which is why they work alongside the approval mechanisms. The company expects to keep iterating on the classifier as it learns how people use Claude Duet.